A developer choosing a name for a new MCP server should first look at the implementation language. A GitHub integration written in Python would be called `github_mcp`, lowercase and joined with an underscore, while the same integration in Node or TypeScript would be `github-mcp-server`, lowercase and joined with hyphens. These follow the templates `{service}_mcp` and `{service}-mcp-server`, which Anthropic sets out in `mcp_best_practices.md`, the best practices reference of the mcp-builder skill in the anthropics/skills repository.